# Preflight checklist before enabling async tools on a Messages API request

In the Claude Messages API, a request uses async tools once it has the wait tool, a running result (a `tool_result` with `status: "running"`), or a late result (one that follows an earlier result of the same call). Four configuration mistakes make the API reject such a request with a 400 `invalid_request_error` before it calls Claude. Three of them concern a model setting, so check every place where the request names a model.

- [ ] **The request's own model supports async tools.** Otherwise the error says `does not support async tools`. Pick a model that does. If you must stay on the current model, turn the async calls into ordinary calls, each with one final result, and take the wait tool out of `tools`.
- [ ] **Every entry in `fallbacks` supports async tools.** A single unsupported entry produces `uses async tools, which that model does not support`. Delete or replace each such entry, and omit `fallbacks` altogether when no entry is left.
- [ ] **The advisor tool's `model` supports async tools.** If it doesn't, the message contains `cannot be used as an advisor in a request that uses async tools`. Point `model` at an advisor model that supports them, or drop the advisor tool from `tools`. Either edit can fail the prefix check when `messages` hold thinking blocks, and removal carries conditions of its own, so read the advisor tool's rules for multi-turn conversations first.
- [ ] **No two tools share a name.** The wait tool is always named `wait`, so a custom tool with that name triggers `Tool names must be unique`. The custom tool is the one to rename, along with its earlier calls in `messages`.

Batch processing doesn't support async tools, so send these requests outside a batch.